Rafael, a junior developer at a museum's ticketing vendor, assumes that every `POST` needs a JSON payload. Asked to retire a credential held in a vault, he starts drafting a payload with the credential's ID inside and cannot work out what else it should hold.

He can delete the draft. The documented example requests for the Claude API's beta Archive a Credential endpoint send no request body, and the vault and credential identifiers go in the URL path. The examples for `api.anthropic.com` and for Google Cloud (Anthropic managed) include the header `Content-Length: 0`:

```bash
curl https://api.anthropic.com/v1/vaults/$VAULT_ID/credentials/$CREDENTIAL_ID/archive \
    -X POST \
    -H 'Content-Length: 0' \
    -H 'anthropic-version: 2026-10-21' \
    -H 'anthropic-beta: managed-agents-2026-04-01' \
    -H "Authorization: Bearer $ANTHROPIC_API_KEY"
```

The Claude Platform on AWS example also sends no body, but it does not include that header.